A clean-looking plan isn't proof that your deployments are safe. With the Anthropic Terraform provider, the plan says nothing about deployments being archived when their agent goes away, yet every one of them is archived for good. Even an apply that also points them at a different agent loses them, as by default the old agent is destroyed before anything is repointed. The trigger to watch for in a plan is any destroy or replace action on an agent that has deployments.